`container.skills` depends on a second part of a Claude Messages API request: the code execution tool. The field lists Agent Skills, which are packages of instructions, metadata and optional scripts or templates, each identified by `type` and `skill_id`. The listed Skills run inside a container, and that container belongs to the code execution tool. A request that fills in `container.skills` therefore has to include the tool as well.